An office administrator cannot remember which scanned documents are saved on her machine, and once she finds the right one she wants to open it and mark it up. The view-pdf skill in Anthropic's pdf-viewer plugin covers that sequence with three tools. `list_pdfs` takes no arguments and lists the available local PDFs along with the allowed local directories, which answers her first question. `display_pdf` opens the chosen PDF in the interactive viewer, a live display of the document. `interact` handles all follow-up actions after `display_pdf`, including annotation, navigation, text extraction, screenshots and form filling. In her case Claude can call `list_pdfs` to see what is available, `display_pdf` to open the file she picks, and `interact` for every change after that.